A regional furniture retailer's marketing analyst, Tomás, gets a dozen one-off questions a week: which channel contributed most, whether paid search is topping out, why last week's spend looked odd. He would rather ask in plain English than build each report by hand.

The Lifesight connector links Claude to his company's Lifesight workspace. Lifesight is a marketing measurement platform, and once connected, Tomás can explore its data through natural-language questions. The areas covered are channel contributions, saturation, causal attribution, geo experiments, creative and tactic spend, data-source health, spend anomalies and saved plans.

His three weekly questions map onto that list directly. The first concerns channel contributions, the second concerns saturation, and the third concerns spend anomalies. What he can actually learn depends on the models, experiments and data sources present in his workspace.